Jorge administers developer machines at a fintech startup and is puzzled. He restricted Claude Code to company-deployed automation and force-enabled an internal plugin through managed `enabledPlugins`, yet developers working in the terminal report that the plugin is switched off.

The plugin has a `command` source, and that is the reason. While the managed setting `allowManagedHooksOnly` is `true`, Claude Code disables plugins with a `command` source in terminal sessions, and force-enabling them in managed settings does not exempt them.

To allow such plugins, Jorge sets `disableCommandPluginSources` to `false` explicitly. Leaving that key out is not enough.

```json
{
  "allowManagedHooksOnly": true,
  "disableCommandPluginSources": false
}
```

The same explicit `false` also lifts the block that `allowManagedHooksOnly` puts on marketplace `headersHelper` commands in Claude Code v2.1.238 or later, so Jorge weighs both effects before deploying it.